What matters for linked media is the file that comes back, not the address. If a signed link to a chart image is replaced by a freshly signed link on turn six, and both deliver identical bytes, the thinking blocks from earlier turns of the Claude API conversation stay valid. This tolerance for rotated or re-signed image and document URLs is part of the preserved-thinking prefix check, and it holds only while the bytes served are the same.